**How many runners a Claude Code self-hosted fleet needs**

To size the smallest workable fleet for a Claude Code self-hosted environment (public beta, Team and Enterprise), count the owners likely to be active simultaneously, including Claude Tag agents as well as users. For example, three users and one Claude Tag agent active together need at least four runners. The reason is that each runner locks to the owner of its first session and serves nobody else. The `--capacity` flag sets how many concurrent sessions a runner handles, but all of those belong to the locked owner.